**Scheduled and Run now routine runs: artifact permissions in Claude Code**

Scheduled routine runs and runs started with Run now got new artifact behavior in Claude Code 2.1.275 (September 17, 2026). For an artifact the user can edit, these runs could save data to it and republish its page without asking. Three cases were left out of the change and still asked: public artifacts, first publishes, and deletes.